A media group's video division uses Claude Platform on AWS for an internal captioning tool. Its Claude Console organization sits under a parent organization alongside the radio and print divisions. After enrolling in a safeguards beta, the division's admin notices that activity is being recorded. She wants to disable it, and fears that it has reached the sibling divisions.

The recording comes from the Compliance API. In a Claude Console organization that has Enterprise Frontier Safeguards (EFS), she can't turn it off herself.

The parent relationship doesn't carry it further: the Compliance API doesn't spread to the parent organization or to the other organizations under it. A separate path does exist. Accepting the EFS terms turns the Compliance API on for other eligible organizations linked to the same Verification Portal profile.